`BetaClearToolUses20250919Edit` is an edit strategy for context editing, a beta Claude API feature, in the Anthropic Java SDK. `BetaClearThinking20251015Edit` is the alternative strategy. The request carries the configuration like this:

```java
.contextManagement(BetaContextManagementConfig.builder()...)
```

An edit's trigger is a separate object. Build a `BetaInputTokensTrigger` first, then pass it to the edit's builder, which has no `.inputTokensTrigger(N)` shortcut. Running `javap` on the edit and trigger classes shows the exact setter names.